Samir, a consultant, is setting up work-account login to an LLM gateway for two clients, one on Microsoft Entra ID and one on Okta. Both admin consoles ask where to send a developer's browser once the login is finished, and he doesn't know what to enter.

That value is the redirect address for Claude Code's company-account sign-in (v2.1.347 or later), and it differs by provider.

On Microsoft Entra ID, he adds this under **Mobile and desktop applications**:

```
http://127.0.0.1/gateway-sign-in/callback
```

Should the portal refuse it, he adds the address in the app manifest as a redirect URI for a public client.

Okta, like any provider that requires an exact port, needs a port of his choosing in the address. With `53180`, it becomes:

```
http://127.0.0.1:53180/gateway-sign-in/callback
```

The example Okta settings carry the same number as `redirectPort` in `inferenceIdpOidc`.